Phase 0 (Discover) is the first setup phase of Anthropic's On-Call Kit. It probes the connections available in the team's incident channel and outputs `STACK.md`, the file that maps capabilities such as the pager to the tools actually connected. In the kit's fictional web-shop example, the channel had four connections, and the probe found that the pager credential could read incidents but received a 403 when listing services. That permission failure was recorded as a gap and was not papered over.